**Glossary: the words inside Claude Tag API error messages**

Error messages from the Claude Tag API sometimes use different names from the ones administrators use day to day. The API is in beta, requires the header `anthropic-beta: experimental-claude-tag-2026-10-21`, and is available only to Claude Enterprise organizations. A Bundle holds items such as credentials and domain entries, and a domain entry allows or blocks requests to hosts.

**Bundle Domain.** This is one of a Bundle's domain entries. Two messages show the term in use:

```text
another Bundle Domain of the bundle has the same match and action
```

That text goes with the code `domain_already_exists`. The entry that collides with your request is identified in `error.details.domain_id`.

```text
the Bundle Domain is read-only
```

This one goes with `domain_read_only`, returned when you try to update or delete a read-only entry. The API can't make that change. Edit or remove the entry in claude.ai, and if claude.ai doesn't list it, ask your Anthropic account team.

**Network rule.** In a `credential_host_restricted` message, this phrase also means a domain entry, so the thing to look for is the entry that blocks the host.

**`credential_host_restricted`.** The word "credential" in this code is misleading when the failed request concerned a domain entry, because both kinds of request can produce it. A credential request gets a message that starts with `allowed_hosts` or `auth.token_endpoint`. A domain entry request gets this message:

```text
match.hosts: a network rule of the organization that this API cannot change blocks requests to a host
```

The field name at the start of the message tells you which kind of request was refused.